# Briefing for product leads: what an `fto-triage` memo means for a launch

**What it is.** `fto-triage` is a skill in the ip-legal plugin of Anthropic's claude-for-legal repository. It directs Claude through a first look at patents that might block a product, a question known as freedom to operate (FTO). The memo shows a GREEN / YELLOW / RED result with a one-sentence reason, but its disclaimer says that "no obvious blocking patents" means only that the triage did not find one.

**Where to find things.** Subject and Search scope describe what was examined. "Patents identified" and "Claim charts — first pass" hold the findings. "Open questions" and "Signals (not confirmed patents)" come after them. The memo ends with "Recommended next steps", "Willfulness note" and "Citation verification".

**What it will usually recommend.** The template puts a full FTO study by patent counsel first. The exception needs two conditions together: the search found nothing, and a comprehensive search has already been run. For routing, the memo points to the patent outside counsel named in the practice profile, `~/.claude/plugins/config/claude-for-legal/ip-legal/CLAUDE.md`.

**Why a surfaced patent matters.** The skill instructs Claude to flag willfulness risk every time. When a triage surfaces a specific patent, the company then has knowledge of it. The memo's willfulness note says that proceeding without further counsel review after that point can support a willfulness finding and enhanced damages under § 284. Patent counsel should document the path forward, and the decision to launch, design around or license is to be informed by a formal FTO opinion and counsel's judgment, not by the triage.